**Q: I used to rerun `/export notes.txt` in Claude Code to save my conversation, and now it refuses. What changed?**

On Claude Code v2.1.327 or later, `/export` refuses a filename that already exists, so pick a new name each time:

```
/export notes-2.txt
```

The command, written `/export [filename]`, exports the current conversation as plain text. Given a filename, it writes straight to that file. Run with no filename, it opens a dialog where you choose between copying the conversation to the clipboard and saving it to a file.